Session after session in the classic renderer with no startup message can mean that Claude Code (v2.1.236 or later) has stopped retrying fullscreen rendering, a research preview. That happens when two fullscreen sessions on the machine have crashed before starting successfully, and it lasts until the user runs `/tui fullscreen` or updates Claude Code. The notice comes in the session after the second failure, later sessions stay silent, and it reads `Claude Code's fullscreen renderer has repeatedly failed to start on this machine`.